**Q: I heard you can start Claude's answer for it. How does that work, and does it work on every model?**

The technique is called prefill. In the Messages API, including requests sent through the beta Message Batches endpoint, you end `messages` with an `assistant` message. The response then continues immediately from that content, which constrains part of the reply:

```json
[
  {"role": "user", "content": "What's the Greek name for Sun? (A) Sol (B) Helios (C) Sun"},
  {"role": "assistant", "content": "The best answer is ("}
]
```

Here the response picks up right after the opening parenthesis. Prefill is not available everywhere: on models that don't support it, creating a message that ends with a partial `assistant` response returns a 400 error. Confirm that your chosen model supports prefill before relying on it.